Rafael administers Anthropic workspaces for a university's research computing group. He needs a list of only the workspaces attached to a handful of user profiles, and he would like Terraform to produce it.

Version 0.2.0 of the Anthropic Terraform provider (2026-12-15) added a `user_profile_ids` filter to the `anthropic_workspaces` data source. When he supplies profile IDs there, the data source returns only the workspaces that have one of those user profiles attached. The filter takes at most 10 IDs, so his handful fits in a single lookup, while a longer list would exceed the limit.

The same release carried two other API additions: IAM user and root user caller types for Amazon Bedrock, and reporting of automatic approvals of spend-limit increases.